Gareth writes internal tools for a property management firm. He wants an agent to fill in a contractor portal's web forms, move between several open pages, notice when an invoice downloads, and occasionally attach a document. He doubts that taking screenshots and clicking will cover all of that.

Anthropic's browser use tool, `browser_toolset_20260801`, adds five capabilities on top of screenshot-and-click control:

- element references
- form input
- tab management
- download reporting
- file upload, which is opt-in

These line up with Gareth's list. Form input covers the portal's forms, tab management covers the open pages, and download reporting covers the invoices. Attaching a document is the one item that needs a decision from him, because file upload is available only if he opts in. All of it happens in a browser that his application hosts, since this is a client toolset for API accounts.